Can a conformant peer detect the change? That yes-or-no question determines whether a Model Context Protocol (MCP) Standards Track SEP needs a conformance test to reach `Final`. Whether the proposal seems major plays no part, because people can disagree about what counts as major, while detectability by a peer is objective. The criterion is the observable-behavior scope of SEP-2484, a Process SEP created on 2026-03-27, which listed a gate on only "major" SEPs among its rejected alternatives.